A marketing agency keeps a catalog page of the skills that its teams have uploaded for Claude. The page lists them, shows each one's revision history and offers a download of any revision. The developer expects to need several read permissions.

Two are enough on Claude Platform on AWS, where IAM actions use the `aws-external-anthropic` prefix. `ListSkills` authorizes `GET /v1/skills`, and `GetSkill` authorizes four routes:

- `GET /v1/skills/{id}`
- `GET /v1/skills/{id}/versions`
- `GET /v1/skills/{id}/versions/{version}`
- `GET /v1/skills/{id}/versions/{version}/content`

Listing the versions of one skill therefore falls under `GetSkill`, even though it returns a list. The catalog's role gets `ListSkills` and `GetSkill`. Whoever adds a new skill with `POST /v1/skills` needs `CreateSkill`, and whoever removes one with `DELETE /v1/skills/{id}` needs `DeleteSkill`.